State, local, tribal, and territorial governments are all within reach of a 40% discount on Claude. The reduction, which applies to Claude Enterprise, Claude for Government, and the Claude API, comes from an agreement Anthropic announced on October 27, 2026 with the General Services Administration (GSA), and Anthropic said the discount extends to each of those four kinds of government.